Where on AWS can a cut-off Claude Mythos 5 response be finished in a follow-up Messages API request? Claude Platform on AWS doesn't list the model for the Resumable Messages beta, the feature that makes this continuation possible. Amazon Bedrock (bedrock-runtime) leaves it off as well. That narrows the answer to Amazon Bedrock, with the caveat that its beta isn't available in AWS GovCloud.